# Design note: storing GitHub integration activities from the Compliance API

**Scope.** This note covers a table that holds the three GitHub integration activity types returned by `GET /v1/compliance/activities`.

**Event labels.** The stored label follows what each type records:

- `claude_github_integration_created`: a GitHub integration was enabled for the organization.
- `claude_github_integration_deleted`: a GitHub integration was disabled for the organization.
- `claude_github_integration_updated`: a GitHub integration's configuration was updated.

**Grouping column.** All three types carry `integration_id`, a string holding the integration's tagged ID, for example "claude_sync_source_01HX...". Rows are grouped on it rather than on names, because the name fields are optional.

**State columns.** `enabled` and `previous_enabled` are stored as nullable booleans. On the created activity, `enabled` tells whether the integration is enabled after the change, and `previous_enabled` tells whether it was enabled beforehand. Null must not be turned into `false`, since a null `previous_enabled` is the value for an integration that had never been configured. The deleted activity also has both fields, and they are optional there too. The created activity may bring an `attestations` array of objects, which is kept as received.

**Name columns.** On the created and deleted activities, `organization_name` is the name of the GitHub organization that the integration is, or was, connected to. We call the column `github_organization_name` so that nobody reads it as the companion of `organization_id` or `organization_uuid`, which are separate fields on the same activity. `repository_name` is the connected GitHub repository's name. Both names are given only when known, so both columns allow null.